**Worked example: reviewing an Android project against the Zoom plugin's compatibility notes**

Suppose a developer maintains an Android app that uses the Zoom Video SDK, along with a backend service that holds the app's token logic. The developer is upgrading to version 2.5.0 and reviews the work against the Android versioning reference in the partner-built Zoom plugin for Claude, which lives in the GitHub repository anthropics/knowledge-work-plugins.

The review starts with the package contents. The reference states that the Zoom Video SDK for Android 2.5.0 package includes `mobilertc.aar` together with sample modules. An `.aar` file is an Android library archive. The developer unpacks the download and checks for both items.

Attention then turns to the backend. One of the reference's compatibility notes reads: "Keep app and backend token logic aligned with the same Video SDK release family." Because the app is moving to 2.5.0, the developer looks at the token logic on the server and confirms that it lines up with the release family the app will now use.

The last part of the review covers build configuration. The project already has ProGuard/R8 rules, which configure Android's code-shrinking tools, and it already has a set of permissions. Both were in place under the earlier SDK version, but the reference advises revalidating ProGuard/R8 rules and permissions whenever the SDK is upgraded. The developer goes through each again before treating the upgrade as finished.